# How to upgrade live conversations from Claude Mythos Preview, Fable 5, Mythos 5, or Opus 5

An upgrade changes the model ID on conversations that already contain thinking blocks, the reasoning Claude produced on earlier turns. Keep sending the whole history, and work through these steps.

**1. Pick a target that reads the existing blocks.**

- From Claude Mythos Preview, the reasoning survives only on Claude Fable 5 or Claude Mythos 5. Any other target answers without it.
- From Claude Fable 5 or Claude Mythos 5, move to Fable 5.1, Mythos 5.1, Fable 5.2, or Mythos 5.2. Blocks from Fable 5.1 and Mythos 5.1 have those same four readers. Claude Opus 5.6, Opus 5.5, Sonnet 5.6, Sonnet 5.5, and Haiku 5.5 read none of them.
- From Claude Opus 5 (or Claude Opus 5.5), the choices are Fable 5.2, Mythos 5.2, Fable 5.1, Mythos 5.1, Opus 5.6, Opus 5.5, and Sonnet 5.6. Claude Sonnet 5.5 and Claude Haiku 5.5 can't read these blocks.

**2. Fix the thinking setting.** Models with preserved thinking, including `claude-opus-5-6` and `claude-fable-5-2`, return a 400 error for this setting:

```text
thinking: {"type": "enabled"}
```

Send this one, or omit `thinking`, which also yields adaptive thinking on these models:

```text
thinking: {"type": "adaptive"}
```

If requests use `"disabled"` or `"between_tools"`, confirm that the target accepts that type.

**3. Know what a rollback reads.** Claude Opus 5 reads only its own blocks plus those of Opus 4.8, Sonnet 5, Haiku 4.5, and earlier Opus, Sonnet, and Haiku models. Claude Fable 5 and Claude Mythos 5 read each other, Mythos Preview, Opus 5, and that same earlier group. Reasoning that Opus 5.6 or Fable 5.2 added after the upgrade is therefore dropped on a rollback request, with no error.